**We published an over-the-air update to our Expo app yesterday and I'm nervous about it. Can the Expo plugin for Claude tell me whether it's crashing or how many people picked it up?**

The `eas-update-insights` skill exists for that check. In the Claude plugin marketplace, the Expo plugin's listing says this skill checks the health of updates published with EAS Update, and labels it as an EAS service (paid). The measures it names are crash rates, install and launch counts, unique users and payload size. It also covers the split between embedded users and OTA (over-the-air) users for each channel. Crash rates answer your first worry, and install counts and unique users speak to the second.